**Q: Oops, I hit Return in a Claude Docs comment expecting a second line and it posted my half-finished thought. What should I have pressed?**

Shift+Return (Shift+Enter on Windows) is the key combination for a new line inside a comment box. Plain Return posts the comment, and so does Cmd+Return; on Windows, Enter and Ctrl+Enter both post it.

Two more keys are useful in the comment box, and both are the same on Mac and Windows. Typing @ lets you mention someone in your comment. Escape discards the draft or leaves the box, so be careful with it when you've typed something you want to keep.